Finaloop, a plugin on the Claude marketplace, says in its listing that users can ask about sales and profits, blended ROAS (return on ad spend), true SKU (stock keeping unit) margin, cash runway and anomalies from a Claude conversation. The listing introduces these topics with the words "Ask anything." It also states that users can build dashboards and schedule reports in plain English.